When `error.details.error_code` is missing from an External Storage activate error (Admin API, Enterprise Frontier Safeguards beta), the HTTP status carries the meaning. A 400 says Anthropic refused the AWS account ID, bucket name, or region for Amazon S3, or the region, project number, or bucket name for Google Cloud Storage; its `message` tells you what to do. A 503 says Anthropic couldn't run its check. Retry in a few minutes, and tell your Anthropic account team if it keeps recurring. For Amazon S3, the attach request can return that 503 as well.